**Building a starter template for my team's Claude projects in Java. The client builder has SSL methods, so shouldn't a thorough template fill them all in?**

Leave them out. The Anthropic Java SDK builder does accept these three calls:

```java
AnthropicClient client = AnthropicOkHttpClient.builder()
    .fromEnv()
    .sslSocketFactory(yourSSLSocketFactory)
    .trustManager(yourTrustManager)
    .hostnameVerifier(yourHostnameVerifier)
    .build();
```

Most applications should not call any of them and should rely on the system defaults for HTTPS. Those defaults contain special optimizations, and modifying the implementations can lose them. A template that sets all three would carry that risk into every project built from it, so drop the three lines and keep `fromEnv()` and `build()`.